# Comparing `middle_click`, `mouse_move` and `navigate` in the Claude Messages API

Three tools in the browser toolset of the Claude Messages API differ in what they do and in how their destination is given.

| Tool | Action | Destination | Input type | Config overrides |
|---|---|---|---|---|
| `middle_click` | Middle-clicks | Viewport coordinate or element reference | `BrowserMiddleClickInput` | `BrowserMiddleClickConfig` |
| `mouse_move` | Moves the pointer, with no click | Viewport coordinate | `BrowserMouseMoveInput` | `BrowserMouseMoveConfig` |
| `navigate` | Goes to a URL, or back, forward or reloads in history | A `url` string | `BrowserNavigateInput` | `BrowserNavigateConfig` |

A viewport coordinate is a point measured in viewport pixels, in the same frame as a full-viewport screenshot. An element reference is an identifier such as "ref_7" that an earlier `read_page` or `find` result returned. References are scoped to the tab that produced them and become stale after navigation or a major re-render.

The two pointer tools part ways on both action and destination. `middle_click`, whose calls appear as `BrowserMiddleClickToolUseBlock`, can be aimed at a coordinate or at a referenced element. `mouse_move`, whose calls appear as `BrowserMouseMoveToolUseBlock`, takes the pointer to a coordinate without clicking.

`navigate` is addressed by text. Its `url` string holds either an address or one of the history words "back", "forward" and "reload". When an address has no protocol, https:// is the default.

The last column lists per-tool config override objects. Other browser tools have them too: `new_tab` has `BrowserNewTabConfig`, `read_console` has `BrowserReadConsoleConfig`, and `read_network` has `BrowserReadNetworkConfig`.